### What has the customer already been told?

**Asked chattily:** I'm writing the error screen for `user_profile_already_linked` in our Claude linked billing app and don't want to contradict whatever Anthropic's page said. Does the person get any instructions before landing back with us?

**Answer:** In one case, yes. With Claude Platform OAuth linked billing (beta), suppose the error reaches your redirect URI because the person's organization is already connected through another of your user profiles. The `error_description` then starts `This organization already has an active connection`. By that point `auth.claude.com` has asked the person to contact you with this error code. Your screen can build on that by showing how to reach you, and your support staff should recognize `user_profile_already_linked` when someone quotes it.